Pasting `max_retries` from a Python snippet into a C# service got a payroll-help chatbot's developer nowhere. She wants throttled high-speed Claude calls to stop retrying automatically, and a colleague on a Java service needs more attempts, not fewer.

Anthropic's SDKs retry fast mode (`speed: "fast"`) `429` errors up to two times by default. The setting that raises, lowers or disables this is spelled per language:

| SDK | Setting |
| --- | --- |
| Python | `max_retries` |
| TypeScript, PHP | `maxRetries` |
| Java | `.maxRetries()` |
| C# | `MaxRetries` |
| Go | `option.WithMaxRetries()` |
| Rust | `.max_retries()` |

Python can apply it to a single call:

```python
client.with_options(max_retries=0).messages.create(
    model="claude-opus-5-5",
    max_tokens=1024,
    speed="fast",
    messages=[{"role": "user", "content": "Hello"}],
)
```

A value of `0` also disables retries for other transient errors, such as overloaded and internal server errors.